**Building a missing template for later reuse**

A legal team may have no template configured for a given inquiry type. If the user wants one made, Claude is directed to work through a Template Creation Guide, show the completed template for review, and then suggest saving the approved version to local settings so that it is available in future. Local settings, for example `legal.local.md` or a templates directory, are where templates are looked up. This procedure is the sixth step of `/legal-response`, a skill in Anthropic's Legal Productivity Plugin.